# Design note: identity and secrets for a Claude Desktop on 3P gateway

**Architecture.** We will run Claude Desktop on third-party (3P) with a self-hosted LLM gateway as the inference provider. LiteLLM, Portkey, and an in-house proxy are all candidates. Model requests from the Claude and Code tabs go to the gateway, which passes them to the provider serving the Claude models. Our gateway requires mutual TLS (mTLS), meaning that each client presents a certificate.

**User identity.** Single sign-on is the credential, because it attributes requests to individual users and keeps our identity provider's MFA and conditional access in force. Users sign in with their own work accounts. Validation is our job: the gateway must be configured to check the token's signature, audience, and issuer. The single sign-on setup replaces the usual app configuration step.

**Certificate files.** Sessions run on Claude Code, which reads the certificate and private key from PEM files. Commands in a Code session may be able to read those files, so every device receives its own certificate, and only the users who run Claude Desktop get read access. A separate certificate is issued as files whenever the key can't be exported from the OS store.

**Encrypted keys.** An encrypted key requires `CLAUDE_CODE_CLIENT_KEY_PASSPHRASE` in Claude Code managed settings. The value is stored in plain text that the device's users can read, so it does not hide the key from them.

**Remote environments.** Code sessions over SSH or in Windows Subsystem for Linux (WSL) need a certificate for Claude Code on the SSH host or in the distribution. Newly created managed settings can replace Claude Desktop's policy, sandbox included, so keys are added by the documented procedure.